**Q: New to this. My retry error lists parameters that "must be omitted." Do I need a fresh token?**

Your current token is still the one to use. The error comes from fallback credit, a Claude Platform beta (`fallback-credit-2026-07-01`) in which a retry on a fallback model redeems a token from a refused request:

```text
fallback_credit_token: {fields} must be omitted from the retry to redeem the token
```

It's a 400 `invalid_request_error`, and `{fields}` holds the names of settings that the refused request used but the fallback model doesn't accept. Remove the listed fields and resend with the same token before its 5 minutes run out. Leave the rest unchanged, since other differences from the refused request can cause a mismatch error.